**Q: I'm new to the Claude API. How much infrastructure do I have to set up for a "server-side" tool?**

You set up none for running the tool itself. A server-side tool is an Anthropic-provided tool that runs entirely on Anthropic's infrastructure. Your part is to declare it in the `tools` parameter of the request, and Claude handles the rest.

Compare that with a client-side tool, where Anthropic defines the tool but your own application code (your harness) has to execute each call Claude makes. With a server-side tool, that execution step isn't yours to write. Code execution, web search and web fetch all work this way, so adding one of them to `tools` is how you make it available to Claude.